**Zero data retention and Claude Opus 5.6 on Google Cloud**

A zero data retention (ZDR) arrangement calls for a check before you use Claude Opus 5.6 on Claude Models on Google Cloud (Anthropic managed), the Claude API run by Anthropic and reached through a Google Cloud project. Customers who hold such an arrangement should confirm that it applies to this model before sending any request with the model ID `claude-opus-5-6`.